`interrupted` is the `result` on a `span.outcome_evaluation_end` event in Claude Managed Agents (beta) whenever a `user.interrupt` arrives while an outcome (a rubric-graded task) is active. It is emitted even if the grader had not yet started evaluating. One exception applies: an interrupt sent while the session is paused at its session budget is accepted and ignored.